**Opting in to repository features before they join the standard API**

Whichever supported model an agent runs on, from `claude-sonnet-4-6` to `claude-fable-5-2`, mounting GitHub repositories in Claude Managed Agents is a beta capability. Capabilities at that stage are reached through a beta header, the mechanism for using experimental features ahead of the standard API. For GitHub access, the required header value is `managed-agents-2026-04-01`.